Moving an application's Claude traffic to Microsoft Foundry leaves its earlier retention arrangement behind if that arrangement belongs to a Claude Console organization. Owning both accounts makes no difference. The Foundry calls follow whatever Anthropic has configured for the Azure subscription, which you can ask your Anthropic account team or Microsoft seller about. No data retention setting of the Console organization applies to them, and that includes any form of zero data retention (ZDR) the organization has.